Which files can the loop edit, and which settings are off limits? Anyone approving iterative changes to a Claude-powered app against a fixed eval (eval hill-climbing) should be able to answer that with a single look. The answer takes the form of two lists side by side. Items agreed as editable go under "will change," and items agreed as fixed go under "won't touch." This two-column layout is the scope table, and it is part of the plan confirmed before any edits begin.